A freelance analyst named Devon has been hired by a regional museum to rework its reporting in Google BigQuery. Before choosing a helper tool, he has two practical questions: what would he need to hand it, and would it start running queries against the museum's tables by itself?

For the Google BigQuery - Automations.app plugin in the Claude marketplace, the listing answers both. The plugin works from schemas, redacted exports or authorized metadata, so Devon can supply the table structures, an export with details removed, or metadata he has been authorized to use. On the second question the wording is direct: "no automatic query execution." The plugin helps plan and review GoogleSQL reporting and estimate query cost from those inputs, but it does not execute the queries automatically. Running the finished query is a separate step that Devon would handle himself.